**Our designers are eager to get a branded meeting interface into our embedded Zoom app. Should we build the custom UI right away, or wait?**

Wait, if you follow the Zoom plugin's preflight runbook for Meeting SDK Web Component View. Its advice is to choose the default/full UI first and to move to a custom UI only after join/start is stable, meaning that joining or starting a meeting works reliably. This sits in the runbook's first step, where you confirm the integration surface. One of its later quick probes describes a healthy flow: join/start completes once on the target platform without stale state. The Zoom plugin is published in Anthropic's `knowledge-work-plugins` GitHub repository.